**Help desk reply: `ant` is missing after a Go install, and cURL needs a token**

Hi Tomás,

You reported two problems with `ant`, the CLI you use to sign in to the Claude API. Here is a fix for each, plus one warning to watch for.

**Your shell can't find `ant`.** You built it from source:

```bash
go install github.com/anthropics/anthropic-cli/v2/cmd/ant@latest
```

That command needs Go 1.26.11 or later, and it writes the binary to `$(go env GOPATH)/bin`. When that directory is absent from `PATH`, add it:

```bash
export PATH="$PATH:$(go env GOPATH)/bin"
```

If you would rather skip Go on your Mac, two other routes exist: `brew install anthropics/tap/ant` through Homebrew, or `curl -fsSL https://platform.claude.com/install/ant.sh | sh`, which also works on Linux and WSL.

**Your cURL requests carry no credential after `ant auth login`.** The Claude SDKs and the CLI look up the stored access token themselves, but cURL has to be handed it. Put this option on every request:

```bash
-H "Authorization: Bearer $(ant auth print-credentials --access-token)"
```

Keep the `$(...)` in the request instead of pasting in the token's value. The token is short-lived, and each run of `ant auth print-credentials` first renews it if it has expired or is about to.

**A warning you may see later.** Should `ant auth print-credentials` say that it couldn't renew the token, sign in again:

```bash
ant auth login
```

Regards,
Developer support